**Q: Someone acks the pager and then goes silent, or the alert clears and comes back. How does oncall-kit's sample policy treat those in-between cases?**

The fictional examples/run1-webshop/ONCALL.md in anthropics/oncall-kit calls these partial states, and each one gets a line in `paging-log.md`. If the pager was acked but the thread shows no activity for 30 minutes while the condition persists, the policy allows one in-thread nudge, and only one, naming the signal that is still firing; it never re-pages. A signal that cleared and then fired again counts as a new paging decision. If a page call "succeeded" but no pager incident is visible within 2 minutes, the fallback alerting path is taken.